When the UI of a Zoom Contact Center integration on Android does not open, there are two places to look. One is the credentials, since the `entryId` or `apiKey` may be invalid. The other is the startup sequence, since initialization or listener registration may be missing. This diagnosis comes from the fast decision tree of the Contact Center Android 5-Minute Preflight Runbook in the Zoom plugin for Claude.